**When the device tool offers only text fields**

Hana manages Macs and Windows PCs for a veterinary chain. Her management tool's custom-settings form gives her text fields only, and she worries that she can't express an on/off switch or a list for Claude Desktop on third-party (3P).

Text is enough. In a macOS plist or a Windows registry source, every configuration value can be a string, booleans and arrays included, so she can type `true` into a text field. Native types work too: the app reads `<true/>`, `<false/>`, or `<integer>` in a profile and `REG_DWORD` in the registry. Those native forms are what the app's own export writes, so an exported file that looks different from her hand-typed strings is normal.

Two other sources are written differently. The Linux managed file and the response from a bootstrap server, which devices fetch their configuration from, take JSON values.